While load-testing a genealogy research assistant, an engineer sees occasional requests use far more of the rate limit than their short answers suggest. They are the requests where old conversation was condensed.

With threshold compaction (Claude Messages API, beta header `compact-2026-01-12`), writing the summary takes an extra sampling step. That step is billed and counts toward rate limits. The response itemizes it in `usage.iterations`, an array with one entry per sampling iteration:

```json
"iterations": [
  { "type": "compaction", "input_tokens": 180000, "output_tokens": 3500 },
  { "type": "message", "input_tokens": 23000, "output_tokens": 1000 }
]
```

The `compaction` entry comes first and covers the summary. The `message` entry follows and covers the main reply. Each has separate `input_tokens` and `output_tokens`. The top-level `usage.input_tokens` and `usage.output_tokens` omit the compaction step, so the engineer should look in the array.